The operations screen for a hotel housekeeping agent shows each tool call as either "ran" or "needs review". One morning a call fits neither label: it never ran, and nobody was asked about it.

That agent runs on Claude Managed Agents on Amazon Bedrock (beta) under the `auto` permission policy, which has three possible results for a tool call. The call can run without approval, it can wait for approval, or it can be denied. The screen needs a third state for denied calls, and the client still has to answer the calls that wait.

If the hotel prefers that a person decides every time, `always_ask` fits, because each call then waits for approval. The developer sets `{"type": "always_ask"}` in the toolset's `default_config.permission_policy` and in each `configs` entry that names another policy.